With 400 test cases and one free afternoon, the developer of a real-estate listing writer built on the Claude API wants to know where to hunt for mistakes in her test suite. She has per-case scores for two variants: a rough first-draft prompt and a carefully refined one that wins almost everywhere.

Those scores already contain a smoke test, meaning a quick check for breakage. She should list the inverted items, the cases where the clearly weaker variant outscores the clearly stronger one. The variants can be models or prompts. Such an item is far more often a bug in the case or in the grader (whatever decides pass or fail) than a real inversion.

For each inverted item, she reads the prompt, the expected answer, both outputs and the grader's verdict closely, looking for the reason the weaker output earned the higher score.